Management events are the AWS CloudTrail category that Claude Platform on AWS operations of seven kinds fall into, and they are logged by default. The seven kinds are workspace, external key, telemetry destination, compliance, vault, webhook, and rate limit increase request operations. The other category, Data events, covers operations such as inference and has to be configured explicitly before anything is logged.